# Runbook entry: recovering the queue after a worker host fails

This entry covers Claude Managed Agents environments of type `self_hosted`, where your infrastructure executes tools. It assumes a Python orchestrator that reads the work queue through the beta poller and starts one container per work item.

**Situation.** A host went down, and some work items are still leased to a worker that no longer exists.

**Step 1: claim the stranded items.** Pass `reclaim_older_than_ms` to the poller. That argument makes it re-claim items leased to a dead worker.

**Step 2: let the recovery run end.** With `drain=True`, iteration stops once the queue is empty. For `block_ms`, choose a number from 1 to 999, or `None` for non-blocking polls.

**Step 3: leave the stop call to its owner.** `auto_stop` posts a stop signal after the iterator exits. When the launched container makes the stop call itself, set `auto_stop=False`.

**Step 4: filter by type.** The queue can yield items that are not sessions. Code that dispatches containers directly must skip them. The check is built into `handle_item`, but this loop does not call `handle_item`.

```python
async for work in client.beta.environments.work.poller(
    environment_id=environment_id,
    environment_key=environment_key,
    block_ms=None,
    reclaim_older_than_ms=2000,
    drain=True,
    auto_stop=False,
):
    if work.data.type != "session":
        continue
    start_sandbox(work)  # your own container launcher
```

Here `client` is an `anthropic.AsyncAnthropic` instance, and `start_sandbox` stands for your code rather than an SDK function. The six keyword arguments shown are the ones the Python poller takes.